`/code-review` in Claude Code changed its method in version 2.1.274 on September 17, 2026. For every model that has no tuned settings of its own, the command switched to leaner inline review prompts, where it had earlier spawned many review subagents. The change was reported only for models that lack such tuned settings.